An application pinned to `claude-sonnet-4-6` or `claude-opus-4-5-20251101` can have an Anthropic SDK handle its agentic tool loop. So can one on `claude-sonnet-5`, `claude-sonnet-5-5`, or `claude-sonnet-5-6`, and one on `claude-opus-4-6`, `claude-opus-4-7`, `claude-opus-4-8`, `claude-opus-5`, `claude-opus-5-5`, or `claude-opus-5-6`. Those eleven IDs are the Sonnet and Opus models supported by the tool runner, a feature in beta.